# Support reply: why a standalone Console organization sees events but no chats

**Ticket.** "We run Claude API workloads from a Claude Console organization that has no parent. Our security team reads events through the Compliance API. How do we also pull chats and files, and how fast can we poll?"

**Reply.**

Your organization is what Anthropic calls standalone: a Claude Console organization with no parent above it. That places it outside any Claude Enterprise tenant, and the credential it uses with the Compliance API is an Admin API key.

For comparison, an Enterprise tenant is built around exactly one parent organization, the top-level container where identity is centralized. Two sorts of organizations link to that parent. In claude.ai organizations people chat and keep content, and in Claude Console organizations people manage Claude API workloads.

The Activity Feed, which you already read, is offered to Claude Console customers and Claude Enterprise customers alike. These additional areas are covered for Claude Enterprise organizations:

- the directory of users, roles, and groups
- the effective settings in force for each organization
- chats, files, and projects in claude.ai organizations
- sessions in Claude apps such as Cowork and Claude Code

Security, legal, and compliance teams use the API for three jobs: auditing activity, forwarding events to downstream tooling, and retrieving or deleting content. Your Activity Feed access supports the first two. The third depends on the content endpoints, which serve Claude Enterprise data and nothing else, so they have no chats or files to return for a standalone organization.

On polling speed, the ceiling is 600 requests per minute, shared by every `/v1/compliance/*` endpoint. An Enterprise tenant counts that figure per parent organization. Since you have no parent, the 600 requests apply to your organization by itself.